Claude Science, Anthropic's app for research work, was introduced in beta on June 30, 2026 with three stated capabilities. First, it integrates the tools and packages that researchers use most. Second, the artifacts it produces are auditable. Third, it gives its users flexible access to computing resources.